Only someone with the `organization:manage` permission in claude.ai, held by the Owner and Primary owner roles alone, can connect a Claude Enterprise organization to the HTTPS service that approves or rejects its prompts. That person permits the feature organization-wide, sets up and tests the service (known as the AI security server), decides which items get checked and how failures are handled, and puts verdicts into enforcement. Together these steps make up Inference hooks configuration.